"KRAS knockout vs control" and "tumor vs normal lung tissue" are two sample experiment descriptions that a user could give Claude in order to obtain gene expression profiles. The tool that accepts such descriptions is the Synthesize Bio plugin. Its marketplace listing says that any experiment can be described and that the resulting human expression profiles are realistic, generated by the platform's Gene Expression Model (GEM).